**Was the workspace Encryption key option removed?**

*I've always believed that every Claude workspace lets you set an encryption key. The one I opened today has no such setting, so I figure it was dropped or moved. Where did it go?*

The setting was never meant to show on every workspace. **Encryption key**, the workspace setting for customer-managed encryption keys (CMEK), is present only on a workspace that retains data. A workspace that doesn't retain data simply doesn't have it. Select **Standard data retention** for that workspace first, since retaining data is the condition for the setting.

Choose the key with care once you get there: a workspace's key can't be replaced later, and a different key would require a new workspace.